Measuring how many tokens the same prompt consumes at low, default and max effort in Claude Code takes three fresh sessions and a handwritten tally. Launch each at its own level, for instance with `claude --effort low`, paste the identical prompt, and record the token total before exiting. The manual step is needed because the command that shows the total, `/usage`, covers the current session only.